**Configuration review: federation rule for a Linked billing back end**

A teammate proposed these settings for a product that uses Linked billing, the Claude API beta in which customers pay for Claude usage through their own Claude organization.

| Setting | Proposed value |
| --- | --- |
| Identity for Claude API calls | "Client authentication already covers it" |
| Federation rule scope | `workspace:developer` plus `org:admin` |
| Federation rule audience | Blank, with one JWT reused everywhere |

**Comment 1: the back end still needs an account.** Calls to the Claude API are made as a service account, meaning a non-human account in our Claude organization. Only the one selected as the app's operator service account can bill linked customers. Client authentication does a different job: it shows `auth.claude.com`, Anthropic's authorization server, that a request comes from our app. The operator authenticates with a federation rule of its own, and that rule is what lets the back end call the Claude API as the account. Please configure both.

**Comment 2: drop `org:admin`.** The back end has to create user profiles, check whether customers are linked, and unlink them. The default scope, `workspace:developer`, is the one needed for those three tasks. `org:admin` reaches across the whole Admin API and shouldn't be added to this rule.

**Comment 3: one JWT probably won't serve both purposes.** The client assertion, the short-lived JWT used for client authentication, must carry exactly the app's **Expected audience** in its `aud` claim. That value is displayed on the **Client authentication** tab in the Claude Console. A federation rule with a blank audience usually ends up with an audience that differs from it. In that case the back end needs two JWTs, so the plan should account for both.